**No stored logins, few privileges: preparing a browser for Claude**

A clean profile with zero credentials is the starting point for any browser Claude will operate. Some tasks leave no alternative to signing in; those should use a low-privilege account dedicated to the purpose, with a person still approving account-changing actions. Around the browser goes a dedicated virtual machine or container that has minimal privileges and cannot touch internal networks or sensitive filesystems. The executor runs there too, and companion tools are isolated the same way. This setup is the recommended precaution for Claude's browser use tool, `browser_toolset_20260801`.